**Anthropic SDK tracing: stable on seven platforms**

Anthropic SDK OpenTelemetry tracing, which emits spans for SDK requests and tool runner tool uses, has stable status as a feature. It also has stable status on each of these seven platforms:

1. Claude API
2. Claude Platform on AWS
3. Amazon Bedrock
4. Amazon Bedrock (bedrock-runtime)
5. Microsoft Foundry
6. Claude Models on Google Cloud (Anthropic managed)
7. Claude Models on Google Cloud (Google managed)